**Bursty traffic: busy at lunch, dead for long stretches. How do I keep the prompt cache warm between bursts?**

Your case is the one where scheduled re-warms make sense. On the Claude API they're needed only when gaps in traffic last longer than the cache's TTL, its lifetime. While real requests come in more often than every 5 minutes, they keep the cache warm themselves, and you shouldn't add an interval re-warm.

For the long idle gaps you have two choices. Send a `max_tokens: 0` pre-warm request on a schedule just under the TTL, which is 5 minutes for the default cache. Or switch to `ttl: "1h"` and re-warm less often.